To see how the agents of the Deal Desk workshop (Claude Managed Agents) are defined, read `seed/agents/*.yaml`; for the sandbox configuration, read `seed/environments/research.yaml`. Memory entries, CSVs of fictional targets and the outcome rubric sit with them as shared workshop assets in the `seed/` folder. Provisioning is handled elsewhere, by idempotent scripts that hit the Managed Agents API once and record IDs in `.env`. Those scripts are in `bin/`.